A vault in Claude Managed Agents is a store for credentials. Its lifecycle covers creating the vault, adding a credential to it, rotating that credential, OAuth refresh, and archiving. Vaults stand beside agents, sessions and environments as one of four pieces in the high-level architecture of the product. The `ant` CLI can also keep vaults as version-controlled files through `ant apply`.